**Worked Example: Five Days in Lisbon with Claude**

A solo traveler is heading to Lisbon in early June and wants a plan to read on a phone while walking the city. Claude Academy rates this kind of job, a daily travel itinerary, as a personal task taking roughly 15 minutes in Claude.

**First message.** The traveler lists her interests, among them Manueline and Pombaline architecture and genuine fado, and then specifies the deliverable: a Word document designed for mobile use. She asks that it contain day-by-day timing, addresses, alternatives when places are full, daily budget estimates and neighborhood context. She also wants small thumbnail photos at 160x120px for key locations, each paired with a clickable link to a real photo gallery so she can preview a place and browse the full image set.

**Result.** Claude returns an itinerary suited to day-to-day use on the move. The timing is realistic, navigation tips are included, the addresses work with map apps, and fallback choices cover a full restaurant or venue.

**Second message.** The schedule tells her where to be but not how to behave there, so she turns to Research, the Claude feature that searches multiple sources and compiles a complete report:

```
Research practical local knowledge for Lisbon. What should I know about tipping culture, restaurant etiquette, how transit actually works, common tourist mistakes to avoid, and any customs I should respect? I want the full picture from multiple sources, not just one travel blog's take.
```

She now has customs, etiquette and practical details in hand before she arrives.